**Closing out a background tool call that succeeded** I answered a call with `status: "running"` on `claude-sonnet-5-6` (Messages API, async tools). The job is done now. What marks it as over?

Send another `tool_result` block for the same call, with the output in `content` and `status: "completed"`. That value means the call has ended. You can also omit the field: a block with neither `status` nor `is_error` means exactly the same thing.

Don't pair `status: "completed"` with `is_error: false`. A block can't have both fields, whatever their values. If several calls are running, repeat the job ID in this late result, which can help Claude match the output to the right call. The request still needs the wait tool (`wait_20261101`) in `tools`, since its `messages` contain a running result.